On Monday, a property manager approved Claude's sign-in to a utility company's website. On Wednesday, Claude opened the same site in the same chat with no approval prompt, and he suspects his setting was ignored.

His setting still stands. With Claude's saved logins (beta, rolling out gradually on Pro, Max, and Ultra plans in the US), saving a login and signing in to a site are separate actions. After Claude signs in, the browser it used can stay signed in until the site ends the session or someone signs out. The duration depends partly on the browser. The cloud browser, which runs on Anthropic's servers and serves Claude and Claude Duet, can stay signed in for up to seven days after its last use; in Claude Duet, that applies across chats and tasks. The built-in browser in Claude for Mac can stay signed in for future sessions on that computer.